**Quick check: Anthropic's tool use course ends with building a chatbot, right? What comes before that?**

Right, the chatbot lesson is the last of six. Anthropic's tool use course, in the anthropics/courses GitHub repository, lists its lessons in this order:

1. "Tool use overview"
2. "Your first simple tool"
3. "Forcing JSON with tool use"
4. "The complete tool use workflow"
5. "Tool choice"
6. "Building a chatbot with multiple tools"

The order matters, since Anthropic says each lesson builds on key concepts from the ones before it and recommends beginning with "Tool use overview".